Covered Claude Cowork scheduled task runs on Enterprise plans are permanently deleted after their retention period ends, according to Anthropic's Claude changelog entry of December 8, 2026. A covered run is one that falls under the organization's custom data retention, which now includes most scheduled task runs. The deletion removes the run together with its transcripts and workspace files. The retention period is counted from each run's last activity. Anthropic refers readers to the Help Center for details on what is deleted.